**Custom security patterns on a machine without PyYAML**

When Python cannot import PyYAML, write custom per-edit rules for Claude Code's security-guidance plugin in JSON, which needs no extra package on any Python install. The plugin will not add PyYAML itself, and both YAML spellings depend on it. The schema is identical across formats: a `patterns` list whose entries carry fields such as `rule_name`, `reminder`, and `substrings`. The JSON file is `.claude/security-patterns.json`, and the YAML files are `.claude/security-patterns.yaml` and `.claude/security-patterns.yml`.